**`ProxyCommand` and forwarding in Claude Desktop SSH sessions**

A `ProxyCommand` that runs `ssh` is an exception to how Claude Desktop handles forwarding in SSH sessions, which run Claude Code on a remote machine. Desktop leaves settings such as `ForwardAgent` and `LocalForward` off on its own connection to the remote machine. The `ssh` that the `ProxyCommand` runs, however, can forward what the user's SSH config sets for the host that it signs in to. To prevent that, remove the forwarding settings for that host.